**Replacing a calendar reminder with a recurring run**

Every Monday, Ingrid's calendar tells her to check her team's dependencies. She opens Claude, types roughly the same request as last week, and reads the result. On busy Mondays she dismisses the reminder and the check never happens.

Scheduled tasks in Claude Code Desktop, the Code tab of the Claude desktop app, fit this chore. A scheduled task runs Claude automatically on a recurring basis, so nobody has to remember to start it. Ingrid would set one up as a weekly dependency audit. The same feature suits other routines: a daily code review every morning, or a briefing that pulls from her connected tools, meaning external tools such as GitHub, Slack, and Linear that she has connected to the app. The Code tab requires a Pro, Max, Ultra, Team, or Enterprise subscription.